Labels that people attach to an Anthropic environment can be read back in Terraform. Key-value pairs supplied by the user come back as a Map of String in `metadata`, free-text explanation comes back in `description` (which is null if nobody set one), and the human-readable title appears in `name`. All three are read-only on the `anthropic_beta_environment` data source, which ships in the public beta Terraform provider `anthropics/anthropic`.